**Q: I enabled tools in my Claude Agent SDK agent from the workshop, so it should call them on every turn, right? It just answers without them.**

Enabling tools makes them available, but the model decides whether to use them. It may skip them when the request doesn't need them: "say hi" requires no lookup, so ask something that does. It may also skip them when the system prompt doesn't encourage tool use. The starter prompts in Anthropic's anthropics/agent-sdk-workshop repository nudge toward tools, and if you rewrote the prompt, you may have dropped that nudge.

Being explicit in the request helps. Try "Use your research tools to find..." or, for sub-agents, "Delegate the research to the researcher sub-agent."